**Q: We block MCP servers by URL in `deniedMcpServers`. Does that catch Anthropic-provided servers and connectors too, or only the servers people configure themselves?**

It reaches further than it used to, with a condition. Claude Code 2.1.318 (November 4, 2026) changed URL entries in `deniedMcpServers` so that they also block Anthropic-provided servers whose upstream URL matches the entry.

Connectors are the conditional part. The release made URL entries block connectors in cloud sessions and on self-hosted runners, where the session is given the connector's own URL. In any other case a URL entry is not the way to block a connector, and you have to deny it by name. If your deny list holds only URLs, add name entries for the connectors you want blocked outside those cases.